**`SseException`, `AnthropicServiceException`, `AnthropicIoException` and `AnthropicException`**

`SseException` is how the Anthropic Java SDK reports an error event inside a Claude API stream. `AnthropicServiceException` is wider and catches every error response plus every stream error event. `AnthropicIoException` stands for a failed connection, a client timeout, or a connection lost mid-stream. `AnthropicException` catches all of them. These classes are in `com.anthropic.errors`. On the error, `errorCode()` and `type()` each return an `Optional`.

```java
try {
    // call the Claude API
} catch (SseException e) {
    // error event in a stream
} catch (AnthropicServiceException e) {
    // error response
} catch (AnthropicIoException e) {
    // connection failure, timeout, or mid-stream drop
}
```